**Claude Code took my request in completely the wrong direction and it's still going. Do I have to quit and start a new conversation?**

No, you can interrupt it and carry on in the same conversation. Press Ctrl+C to cancel the current generation, then tell Claude Code what to do instead. There's no need to start over.

Suppose you asked it to fix a failing test and it began working on the wrong file. Press Ctrl+C as soon as you notice, and type a correction that names the file you meant. The shortcut works mid-task, so you don't have to wait for Claude Code to finish before redirecting it.